**What makes an eval of a Claude app reproducible when the app looks things up in external systems?**

Fixtures or a test instance. If the flow depends on live external state, such as a database, a search index or a customer's private documents, you need either fixed test data (fixtures) or a test instance of that system so that the eval can be repeated. An inventory assistant that reads stock levels from a production database is a typical case.

Note the dependency while you are first scoping the eval, at the same time as you identify the flow and its entry point. Whether fixtures or a test instance exist shapes everything downstream, so find out before choosing inputs or designing the grading.